Rafael spent a year on a metabolomics study in the old Claude Science desktop app, then added that project to Claude. A new hire is taking over part of the study, and Rafael wants to give her access rather than explain everything again.

Projects added from the Claude Science desktop app can be shared like other projects: on a Team or Enterprise plan, he opens the project and selects **Share**.

He should look through the project's files first, because teammates can see them. Those files include his chats' titles, code, and outputs, plus any chats or project memories that came over as files. The new hire may therefore see more of his working history than the datasets he had in mind.